With PDF support, a PDF file can be sent to Claude as input on Claude Platform. Claude then reads four kinds of content in the file: text, pictures, charts and tables. The feature therefore goes beyond the written words of a document and includes its visual and tabular material as well.